**Decision guide: choosing a network access level for Claude's code execution (Team and Enterprise plans)**

Owners of Claude Team and Enterprise organizations decide how much of the internet Claude can reach while it runs code and creates files in its sandbox, an isolated container. After enabling code execution and file creation, an owner picks one of four levels in Organization settings > Capabilities. The setting is named Allow network egress, where egress means outbound traffic.

**Choose Allow network egress toggled off** if pre-installed packages are enough. Code in the sandbox has no internet access at this level, yet Claude can still build Excel models, create presentations and analyze data. Connectors and artifacts remain able to send data.

**Choose Allow network egress to package managers only** if Claude needs to install software packages. Claude can reach approved package managers such as npm, PyPI and GitHub. This level balances functionality with security, although some advanced features may be limited.

**Choose Allow network egress to package managers and specific domains** if the work depends on particular online resources. Claude reaches package managers plus the domains the owner specifies, each added individually to a whitelist.

**Choose All domains** only when maximum flexibility for file creation and analysis is worth the added exposure. Claude gets full internet access, except for domains on Anthropic's legal blocklist. This is the riskiest of the four options, so review the security considerations before enabling it.